**Q: Suppose I get something wrong on the bucket side. What happens when Terraform tries to create the Anthropic External Storage and Anthropic isn't happy with the bucket?**

The apply fails, and it shows you which checks failed. With the Anthropic Terraform provider, creating `anthropic_beta_external_storage` also activates the storage, and Anthropic checks your bucket during that activation. A failed check is what makes the apply fail.

The next apply then replaces the storage. Since the checks depend on the bucket and on Anthropic's access to it, use the failed checks in the output to fix that setup before applying again. For a Google Cloud Storage bucket, remember that access takes 10 minutes to work after it is granted.